The stop button in the Claude Desktop Code tab interrupts Claude immediately. It is one of two ways to redirect Claude at any point while it reads project files, makes changes, and runs commands according to the session's permission mode. The other way is to type a correction and press Enter, which sends the message without stopping the running action. Claude reads that correction as soon as the current action completes and adjusts before taking its next step.